**`/etc/yum.repos.d/claude-code.repo`**

`claude-code.repo` defines the Claude Code dnf repository on Fedora and RHEL. These commands create it for the `stable` channel and install the package:

```bash
sudo tee /etc/yum.repos.d/claude-code.repo <<'EOF'
[claude-code]
name=Claude Code
baseurl=https://downloads.claude.ai/claude-code/rpm/stable
enabled=1
gpgcheck=1
gpgkey=https://downloads.claude.ai/keys/claude-code.asc
EOF
sudo dnf install claude-code
```

For the `latest` channel, set `baseurl=https://downloads.claude.ai/claude-code/rpm/latest`. During the first install, dnf fetches the signing key and asks for confirmation of its fingerprint. Accept only after checking that it matches `31DD DE24 DDFA B679 F42D 7BD2 BAA9 29FF 1A7E CACE`.